**Does someone have to push every release of the Anthropic Java SDK to Maven Central by hand?**

Not normally. According to CONTRIBUTING.md in anthropics/anthropic-sdk-java, changes made to the repository via the automated release PR (pull request) pipeline "should publish to Maven Central automatically." Manual work comes up only in the other case: if changes aren't made through the automated pipeline, the document says "you may want to make releases manually." Automatic publishing is thus the expected result for changes that go through the pipeline, and a manual release is an option for changes that were made outside it.